`/design-sync` in Claude Code can publish to an existing artifact on claude.ai under two conditions. You must own the artifact or be one of its editors, and the artifact must have no public link. The artifact's owner can resolve either problem, by making you an editor or by removing the public link. After the fix, start a new session and run the command again.